**Kickoff meeting notes: CMEK with AWS KMS for our Claude Enterprise organization**

*Topic.* Planning a customer-managed encryption key (CMEK), an AWS KMS key that we create and give Anthropic access to.

*1. Eligibility.* Dana listed three things that must be true first: CMEK is turned on for the organization, the Compliance API is on, and Anthropic's approval for Access Transparency has come through. She added that an organization whose Claude Console sidebar reads **Account managed by AWS** takes the separate Claude Platform on AWS setup instead.

*2. Who does the work.* On Claude Enterprise the setup needs an Owner or Primary Owner, so Dana takes the Claude side. The equivalent on Claude Platform is Organization Admin. Marek confirmed that he has `kms:CreateKey` and `kms:PutKeyPolicy`. He will check whether we limit AWS KMS access by IP address, because any such rule must allow Anthropic's outbound IP addresses.

*3. New key or old.* An unused KMS key of ours could be adopted by replacing its key policy. It protects no Claude data, so the one extra statement required in that case would not apply. We still chose a new key. Marek noted that a policy can also limit the key to specific workspaces by listing their compartment IDs.

*4. Console plan for Marek.* Switch to the key's region, open **Customer managed keys**, click **Create key**, and configure it. Use the alias `anthropic-cmek`. Leave key administrators, key users and **Other AWS accounts** empty. On **Edit key policy**, click **Edit** and swap the entire policy for the CMEK one, then click **Finish** at Review.